**Keeping prompt caching on for a whole agent conversation**

For a multi-turn agent on the Claude API to write new content to the prompt cache and read earlier content back on each turn, every request in the loop can carry the same caching argument. With the Anthropic Python SDK, that argument sits at the top level of the call, beside `model` and `messages`, and is named `cache_control`:

```python
call_kw = {"cache_control": {"type": "ephemeral"}}
r = client.messages.create(model=MODEL, max_tokens=2048, messages=messages, **call_kw)
```

Here `MODEL` is the model name and `messages` is the growing conversation.